**Three tool calls in a single Claude API message**

Looking up budgets for three employees did not take three separate turns through the model in the Claude Cookbook's expense example from November 2025. One message from `claude-sonnet-4-6` arrived with stop reason `tool_use` and three Tool Use blocks, each a call to the `get_custom_budget` tool. All three came from one line of Python that Claude had written, where `budget_tasks` held one call per employee ID:

```python
budget_results = await asyncio.gather(*budget_tasks)
```

The Claude API capability behind this is Programmatic Tool Calling (PTC), in which Claude's code invokes tools from the Code Execution environment instead of making a round-trip through the model for each invocation.